**Q: We run very long jobs through the Linear × Claude Managed Agents bridge from claude-quickstarts. One went past a day, finished, and no comment ever showed up in Linear. What happened?**

Most likely the route signature expired. The bridge signs each session's reply route with an HMAC called `linear_route_sig`, and the signed text includes an issued-at time. A route older than 24 hours is refused, so that one whose delivery keeps failing does not stay live with no end. The side effect is that an agent run longer than 24 hours loses its reply. If your runs go that long, raise `MAX_AGE_SECONDS` in `src/route-signature.ts`.